Leon, a portrait photographer, has written eight standards for his work and is pleased with them. His worry is that almost any competent photo might pass all eight.

The Practice Articulation Workbook in Claude Academy's "AI Fluency for Creative Work" course ends with a step for exactly this doubt. After you describe your practice and convert the descriptions into standards, the final step is to calibrate: test your standards against one of your older pieces to make sure they can actually tell adequate work from excellent work. Leon would pull one portrait from his archive and apply his eight standards to it. If a picture he considers merely adequate passes as easily as his best work would, the standards are not yet making the distinction that the calibration step checks for.